**Writing the firewall rule for a WSL2 workstation**

An IT technician gets a ticket: a Go developer runs Claude Code in WSL2, and it can't detect GoLand on the Windows host. The technician has run `hostname -I` in the WSL shell, seen `172.21.123.45`, and worked out the subnet `172.21.0.0/16` from the first two segments plus `.0.0/16`.

What remains is a Windows Firewall rule that lets WSL2 traffic reach the JetBrains IDE. She opens PowerShell as Administrator and runs:

```powershell
New-NetFirewallRule -DisplayName "Allow WSL2 Internal Traffic" -Direction Inbound -Protocol TCP -Action Allow -RemoteAddress 172.21.0.0/16 -LocalAddress 172.21.0.0/16
```

On a machine with a different WSL2 subnet, she would adjust the IP range in the command to match. The last step is to close and reopen both GoLand and Claude Code so that the new rule takes effect.